**Cheapest and fastest wins, so I plan to run our whole app on Claude Sonnet 5 at `low` effort. Any reason not to?**

Yes. The `low` level of the effort parameter should be reserved for short, scoped tasks and for latency-sensitive workloads that are not intelligence-sensitive. Give Claude Sonnet 5 a moderately complex task at `low` and there is some risk that it under-thinks.

Where you notice shallow reasoning on complex problems, the better fix is raising effort to `high` or `xhigh`. If a latency requirement really does pin a route to `low`, add targeted guidance to the prompt:

```text
This task involves multistep reasoning. Think carefully through the problem before responding.
```